**Q: After running `/ip-legal:invention-intake`, the filing decision still sits with patent counsel, yes?**

Yes. The skill, part of the ip-legal plugin in Anthropic's claude-for-legal repository, is a triage step for incoming invention disclosures. Its guardrail on routing says that the person who decides what to file is the attorney or agent responsible for patent prosecution, and that "the screen feeds that person; it does not replace them." Routing follows the practice profile, the company-specific configuration that the plugin reads. The memo's verdict of PURSUE, INVESTIGATE or DECLINE is input to that attorney's or agent's decision and is not a patentability opinion.